**Is the rubric optional when I define an outcome in Claude Managed Agents? And do I have to paste the same one into every session?**

It's required, and you don't have to keep pasting it. The `rubric` field of the `user.define_outcome` event in Managed Agents (beta) is Markdown containing explicit, independently gradeable criteria, which a grader uses to score each iteration of the agent's work. It takes two shapes, shown here as Python dicts:

```python
{"type": "text", "content": RUBRIC_MD}
{"type": "file", "file_id": rubric.id}
```

The first passes the Markdown inline. For the second, upload the rubric once with `client.files.upload(...)`, where `rubric` above is the uploaded file, and reference its ID from as many sessions as you like.